**I want Claude Code's reminders about running background subagents to start frequent and then back off. What format does the schedule take? I tried `10m,30m,1h` and got nothing.**

Unit suffixes aren't accepted. `CLAUDE_CODE_WORKER_CHECKIN_SCHEDULE` takes one or more comma-separated waits in whole seconds, each from `1` to `86400`, in plain digits. Any other value or spelling reads as unset, and unset means no reminders. Your schedule is written like this:

```bash
export CLAUDE_AUTO_BACKGROUND_TASKS=1
export CLAUDE_CODE_WORKER_CHECKIN_SCHEDULE=600,1800,3600
claude
```

Each value is the wait before the next reminder, and the last one repeats. Claude is reminded after 10 minutes, again 30 minutes later, and hourly from then on. The variable requires Claude Code v2.1.283 or later and applies when `CLAUDE_AUTO_BACKGROUND_TASKS` is `1`.